**Q: How do I put tags on one specific Zoom Room, and how do I take them off again later?**

Use the room's tags path in the Zoom Rooms API, `/rooms/{roomId}/tags`, and pick the method for the direction you need:

```http
PATCH https://api.zoom.us/v2/rooms/{roomId}/tags
DELETE https://api.zoom.us/v2/rooms/{roomId}/tags
```

The `PATCH` call assigns tags to the Zoom Room and has the operation ID `AssignTagsToAZoomRoom`. The `DELETE` call un-assigns tags from the Zoom Room and has the operation ID `unassignZoomRoomTag`. The first ID starts with a capital letter and the second does not. Both are listed in `rooms.md`, the Rooms endpoint inventory in the Zoom plugin's rest-api skill (anthropics/knowledge-work-plugins repository).